The on-call developer at a drone roof-inspection company needs a short checklist. Report-writing agents call Claude through AWS from the company's own servers, and an agent naming a brand-new model refuses to save.

With `inference.provider` set to `bedrock`, a self-hosted Claude Managed Agents server returns `model is not supported` when it hasn't found the model. There are two possible causes to work through:

1. **The server can't read the Amazon Bedrock model list.** Check the list permissions and the `inference.list_models` setting. To use the model without the list, add a model entry and set its `effort_default`.
2. **Amazon Bedrock lists the model under another ID.** For example, no inference profile for the model has an ID that starts with the configured `model_id_prefix`. Map the model ID.

After changing any setting, she restarts the servers and saves the agent again.